An unconnected ERP affects two points in the RFQ-to-quote chain, because each relies on cost history: the intake's bid/no-bid decision and the pricing step. Both fall back to comparables drawn from documents, and the chain is supposed to announce the fallback instead of silently returning weaker output. The chain is Chain 1 of Anthropic's Claude for Manufacturing plugin, and its pricing step is the quote-build skill.